Every month, a budget analyst named Ines messages an admin asking for screenshots of what Claude costs in each Slack channel, then guesses at next month's figure in a spreadsheet. She can get those numbers herself if she has permission to view the Analytics dashboard. The Claude Tag analytics page at `claude.ai/analytics/claude-tag` shows spend trends, projections, and per-channel reports for Claude Tag, the product that runs Claude in Slack, and it is open to anyone who can view that dashboard. Ines picks a period and reads total spend, projected spend, and spend by channel.

The page is read-only and has no controls. If the trend suggests that a channel needs a lower cap, an admin sets it on the separate usage page at `claude.ai/admin-settings/usage/claude-tag`.